To have your phone alert you when Claude Code finishes a long task, you let Claude judge which moments deserve a push notification and send one. The settings key that grants this permission is `agentPushNotifEnabled`. Two conditions come with it. A local session can send these pushes while its Remote Control connection is active. Turning the key on is also only part of the job, because notifications arrive only after the mobile push notification setup is done as well.